**Q: What exactly do roles cover in self-hosted Claude Managed Agents? Trying to find the gaps for a threat model.**

Roles, such as `developer` and `user`, limit one thing: the requests that a caller makes with their own token. The gap is code that an agent runs. That code can call the server with any credential that its sandbox holds, and the caller's role doesn't narrow what such a credential allows.

For your threat model, list the credentials present in each sandbox. The environment key deserves the most attention, since it can read events and post tool results in every session in its environment. Keep it out of the sandbox, and run each session in a sandbox of its own.